"The founder's playbook," published by Anthropic on May 14, 2026, includes what it calls an operating system for the Launch stage of a startup. Launch is the third of the four stages the playbook covers, after Idea and MVP and before Scale. This Launch-stage operating system replaces founder attention with agentic workflows.